**Is it safe to read `Stdout` directly from a code execution result?**

*Experienced Go dev, new to `CodeExecutionTool20260521Param`. I want the output plus any files Claude generated.*

Check the type first. In the Anthropic Go SDK, this non-beta tool is used on `client.Messages.New` and returns `BashCodeExecutionToolResultBlock`. The block's `b.Content` is a union that can hold a result or an error, so branch on `b.Content.Type`. Files that Claude wrote are listed in `b.Content.Content`, with one `FileID` each:

```go
case anthropic.BashCodeExecutionToolResultBlock:
    if b.Content.Type == "bash_code_execution_result" {
        fmt.Println(b.Content.Stdout, b.Content.ReturnCode)
        for _, output := range b.Content.Content {
            fileIDs = append(fileIDs, output.FileID)
        }
    } else {
        fmt.Println("error:", b.Content.ErrorCode)
    }
```

That case sits inside `switch b := block.AsAny().(type)`. When another tool in the request lists code execution in its `AllowedCallers`, also handle `CodeExecutionToolResultBlock`.